One person working alone falls short of the membership requirement for Claude's Team plan, which sets two members as its minimum and isn't designed for solo use. A group that meets the minimum also has a payment decision to make while signing up, namely whether the Team plan will be billed monthly or annually.